**Amazon EventBridge Scheduler for timed agent sessions**

Amazon EventBridge Scheduler is the AWS service to use for starting Claude Managed Agents sessions on a schedule when the agents run on Amazon Bedrock (beta). It fills a gap: scheduled deployments, which the Claude Managed Agents guides describe for the Claude API, are not available on Amazon Bedrock. A project that follows those guides should swap the scheduled deployment step for a schedule that starts sessions through EventBridge Scheduler.